**`include_inherited` on a Claude Tag channel read**

`include_inherited`, set to `true` when reading a Slack channel through the Claude Tag API (beta, Claude Enterprise only), returns the settings that apply in that channel, combining channel, workspace and organization-wide Slack default values. The parameter is spelled `includeInherited` in Java and PHP and `IncludeInherited` in C# and Go. In Python:

```python
import anthropic

client = anthropic.Anthropic()

channel = client.beta.organization.claude_tag.slack_channels.retrieve(
    "slch_011CZkZmRt4vNq8sHbYw2KdX",
    include_inherited=True,
)

print(channel.settings.instructions)
```